PyMuPDF addresses the first page of a PDF as `doc[0]`, while the Claude API's PDF citations call it page 1 and give an end value one past the last cited page. Take a citation with start 1 and end 2, as in the Claude Cookbook's Citations notebook, which uses `claude-sonnet-5-5` through the Python SDK. Both converted indexes equal 0, so `range(0, 1)` visits just the first page. Getting there means subtracting 1 from `start_page_number` and 2 from `end_page_number` on the `page_location` citation.

```python
start_page = citation.start_page_number - 1  # 1 -> 0
end_page = citation.end_page_number - 2      # 2 -> 0
for page_num in range(start_page, end_page + 1):
    page = doc[page_num]  # doc comes from fitz.open(pdf_path)
```